**A lunchtime code check that stopped halfway**

Ravi, a backend developer, has Claude review his repository at noon each day. He returned from a long meeting to find the run ended partway, after a permission request that he never answered.

Scheduled tasks (prompts saved with a schedule) in the Code tab of Claude Desktop on third-party (3P) wait at an approval prompt and notify the user, but only for a limited time. A prompt that goes unanswered for about 48 minutes is denied, and the run stops.

One kind of prompt differs. If it is for a connector tool that the user set to always need approval, Claude Desktop denies it after 45 minutes instead, and the run goes on without that step. Ravi's run stopped outright, which matches the 48-minute rule.